**`CLAUDE_CODE_OAUTH_TOKEN` and `apiKeyHelper` in a customer's sandbox**

`CLAUDE_CODE_OAUTH_TOKEN` is a Claude Code environment variable and `apiKeyHelper` is a Claude Code setting, and either can take precedence over a configuration profile. The same is true of the `ANTHROPIC_API_KEY` and `ANTHROPIC_AUTH_TOKEN` environment variables. In a sandbox where a `user_oauth` profile supplies a Linked billing customer's OAuth access token, unset all four. They are examples and not a complete list: every credential other than the profile has to go. Linked billing is part of Claude Platform OAuth, a Beta Service.